A network engineer already has a tunnel on the Claude platform. He now wants to add a certificate to it and afterward see all the certificates that belong to it, but he is unsure whether these live at their own top-level address.

In the Tunnels API, certificates are nested under the tunnel, at `/v1/tunnels/{tunnel_id}/certificates`, where `{tunnel_id}` is the tunnel's ID. One path serves both of his goals. Create Tunnel Certificate is a POST:

```
POST /v1/tunnels/{tunnel_id}/certificates
anthropic-beta: mcp-tunnels-2026-06-22
```

List Tunnel Certificates is a GET:

```
GET /v1/tunnels/{tunnel_id}/certificates
anthropic-beta: mcp-tunnels-2026-06-22
```

The `anthropic-beta: mcp-tunnels-2026-06-22` header is required on both. Like the rest of the Tunnels API, these two certificate endpoints are in research preview and may change without a deprecation period.